# Troubleshooting: Claude Code background sessions that keep failing on Windows

Two Windows-specific problems can stop a Claude Code background session (started with `/background` or `claude --bg`) on repeated attempts.

## Exit code 1 and `nothing on stderr` on every start

**Symptom.** The background service, the process that hosts background sessions, is reported as `background service exited before it became reachable` with exit code 1. Where the service's first error line would normally be quoted, you see `nothing on stderr`, which means the service printed nothing before exiting. If you opened the session from agent view, the reason comes after `Couldn't start the background service`.

**Cause.** The file `daemon.lock` names a process that Claude Code can't signal and also can't prove is gone. Each newly started service decides that another service holds the lock, and exits.

**Fix.** When the failure repeats on every start, delete the lock file, then open the session or dispatch again. In PowerShell:

```powershell
Remove-Item ~/.claude/daemon.lock
```

**Locks that need no action.** When Claude Code can prove that the process that wrote the lock is gone, it replaces the lock itself and the service starts. Before v2.1.257, that kind of lock blocked every start until you removed the file by hand.

## `Workspace not trusted` in a directory you already trusted

**Symptom.** Claude Code refuses the session with `Workspace not trusted`, although you accepted the workspace trust dialog for that directory earlier.

**Cause.** On Windows, versions before v2.1.286 could show this message when the directory's trust record had been saved with the path in a different letter case.

**Fix.** Update Claude Code to v2.1.286 or later.